A tool call in a Claude Managed Agents session may stop and wait until the application approves or refuses it, and the code that streams session events supplies that decision. Unattended runs should reply `deny`, and blanket approval, replying `allow` each time, is never the right design. This pausing can occur under the permission policy of type `auto`, written in Python like this within the toolset's `default_config`:

```python
default_config = {"enabled": True, "permission_policy": {"type": "auto"}}
```